**How large an AI improvement must be to count**

An apparent improvement in an AI result counts only if it exceeds the gap between two runs of the same test. For example, if two identical runs of a five-item benchmark differ by one item, a later gain of one item is within that gap and is not a gain. The test therefore has to be repeated before a change is trusted. AI Fluency for Scientists (beta) on Claude Academy teaches this rule in the lesson named "Run it twice".